A freelance consultant has been hired by a furniture chain to review its customer reporting. Before he proposes anything, he wants to learn what the client already has set up, and he asks which kinds of thing he could look for from a Claude conversation.

The client runs Adobe Customer Journey Analytics, and the Adobe Customer Journey Analytics plugin for Claude has eight find tools. They appear on its marketplace listing at claude.com/marketplace/plugins/adobe-cja:

- `find_DataViews`
- `find_Dimensions`
- `find_Metrics`
- `find_Segments`
- `find_CalculatedMetrics`
- `find_Audiences`
- `find_DateRanges`
- `find_Projects`

The `find_` group is the largest among the plugin's 24 tools. Its names cover data views, dimensions, metrics, segments, calculated metrics, audiences, date ranges and projects, so he can use those eight as the headings of his review checklist. Data views and date ranges appear in no other tool name.